The calibration rule in the style guide of Clinical Trial Forecast, a skill in Anthropic's anthropics/life-sciences repository, bans certainty words ("will", "cannot", "unreachable") on estimates and on medium- or low-confidence evidence. Every headline claim carries a confidence level (H/M/L) and its load-bearing assumption. Derived numbers are given as ranges, not points. The text may not be more confident than the material it rests on.